**Questions developers ask about skipped custom tool calls**

These answers apply to custom tools in Claude Managed Agents, which is in beta. A custom tool is one that your application executes on the agent's behalf.

*Doesn't the server stop a denied call for me?*
The tool's code lives in your application, so skipping the call is your job. Each call carries an `evaluated_permission` value of `allow`, `ask` or `deny` (`evaluatedPermission` in Java and PHP, `EvaluatedPermission` in C# and Go). Inspect it before executing anything. An application that ignores it can run denied calls or calls still awaiting approval.

*How does the agent find out about a `deny`?*
It receives a tool result saying the call was denied. Your part is to leave the tool unexecuted.

*Can I overrule a call that the server denied under the `auto` policy?*
No. A `user.tool_confirmation` for an event whose `evaluated_permission` is anything other than `ask` gets a 400 error.

*Is `deny` the only reason to skip a call?*
There is a second one. If the call closed before your application ran it, as can happen after an interrupt, do not run it.

*Do I have to write these branches myself?*
Not if you use the SDK tool runners in Python SDK 2.16.0, TypeScript SDK 1.16.0, Go SDK 2.17.0 or later. Environment workers in those versions handle the logic as well. Sending the confirmation for an `ask` call remains your application's task. Older tool runners and environment workers can run denied calls, so update before you put a policy on a custom tool.